Priya maintains a small open-source library and already writes most of her code with Claude Code. She wants something that will look for security holes in the library and also help fix them, without moving to a different tool.

Claude Security, a plugin in the Claude plugin marketplace, addresses this need. It provides vulnerability scanning and patch generation, with researcher agents and adversarial validation. The plugin takes the vulnerability detection and patching capabilities behind Claude Security and packages them for Claude Code, so Priya can use them in the environment she already works in.

She should know that the Claude Security plugin is in beta. To try it, she installs the plugin and runs `/claude-security` in Claude Code.